**Q: Our MCP server issues some scopes dynamically. I understood that every scope we might ever demand has to be published in `scopes_supported`. Are we out of spec?**

You are not. The Model Context Protocol (MCP) authorization specification (version 2026-07-28, for HTTP-based transports) doesn't require a server to surface every dynamically issued scope through `scopes_supported`, the field in its Protected Resource Metadata document. It does say that servers SHOULD strive for consistency in how they construct scope sets. A dynamically issued scope can be named in the `scope` parameter of your `WWW-Authenticate` challenge. Clients MUST treat that challenge as authoritative for the current operation and MUST NOT assume it has any particular set relationship to `scopes_supported`.